**Troubleshooting: 403 errors from an MCP tunnel in Claude Enterprise**

*Symptoms.* The setup component (`setup`) fails with 403, or the tunnel client (`tunnel-client`) logs `HTTP 403 Forbidden`.

*Cause to check.* Your organization has a Claude IP allowlist, and the address that the tunnel stack's traffic leaves from is missing. The allowlist applies to both kinds of tunnel token, connect tokens and setup tokens.

*Fix.* An Owner or Primary Owner adds the egress address of each cluster, host, or forward proxy. When the deployment uses a forward proxy, remember which traffic passes through it: the stack's connections to Anthropic do, and nothing else from the stack does. The forward proxy's egress address therefore belongs on the list.

*Why the error can appear long after the change.* Anthropic checks the address at two moments: when setup runs and when a tunnel client connects. A tunnel client that is already connected feels an allowlist change only at its next connection, which happens within 24 hours. If someone removed an address in the morning and the tunnel kept working, a 403 later that day can still come from that edit.

*Why setup can fail on an established tunnel.* The setup component calls `api.anthropic.com` on TCP 443 on every run with a setup token, and a later replacement of the certificate authority (CA) is such a run. The address is checked on that run too, so confirm that the egress address in use is allowlisted before you start it.